During a security incident, a Claude Enterprise team may need to cut off three kinds of access for one member together. The first is the account's sign-in sessions, wherever they are open. The second is the set of browsers, computers, and phones that the person marked as trusted for sensitive actions, all of which need a fresh registration afterward. The third is the OAuth tokens that apps hold for this organization. The beta Admin API request `POST /v1/organizations/users/{user_id}/sign_out` covers all three, though it leaves in place anything that a device has already stored.